**Starting a memory reorganization job from the command line**

A developer who wants past sessions turned into a reorganized memory store on the Claude API can start the job with one curl call. The API key goes in as a bearer token, the version header is `2026-10-21`, the content type is JSON, and the beta header is `dreaming-2026-04-21`. In the body, `model` takes a supported model ID in place of `"string"`, and `inputs` names the memory store and sessions. The call goes to the beta Create a Dream endpoint, `https://api.anthropic.com/v1/dreams`.

```bash
curl https://api.anthropic.com/v1/dreams \
    -H "Authorization: Bearer $ANTHROPIC_API_KEY" \
    -H 'anthropic-beta: dreaming-2026-04-21' \
    -H 'anthropic-version: 2026-10-21' \
    -H 'Content-Type: application/json' \
    -d '{
          "model": "string",
          "inputs": [
            {"session_ids": ["sesn_..."], "type": "sessions"},
            {"memory_store_id": "memstore_...", "type": "memory_store"}
          ]
        }'
```